A stock photography site turns photographers' keyword lists into captions by sending Claude many prompts together. Its developer has the submission working in Rust and wrote a call to fetch the captions on the very next line, before checking whether the work had finished.

The order matters in the Message Batches API on Claude Platform. With the Anthropic Rust SDK, `batches.results(&batch.id).await?` is called after the batch has ended, meaning `batch.processing_status` is `MessageBatchProcessingStatus::Ended`. The returned value is bound with `mut` and read line by line with `try_next`:

```rust
let batches = client.messages().batches();

// Once the batch has ended:
let mut results = batches.results(&batch.id).await?;
while let Some(line) = results.try_next().await? {
    println!("got a result for {}", line.custom_id);
}
```

Each `line` has a `custom_id` naming its request and a `result` holding the outcome. Lines arrive in any order.